**Call time limits with async tools (Claude Managed Agents, beta)**

The time limit for a call that your code answers is one you set yourself, for each such call. When a custom tool call reaches that limit, stop the work in your code and send a `user.custom_tool_result` event with `is_error` set to `true`. The same steps serve a user's request to cancel. If the call is still waiting for your confirmation, deny it rather than returning a result.